**Q: We handle each stop reason in our PHP code, and `model_context_window_exceeded` isn't on the list we wrote back in June 2026. Is it a real value?**

It is. The Anthropic PHP SDK added `model_context_window_exceeded` as a new stop reason in version 0.39.0, released on 2026-07-23. A stop reason is the value that reports why a response ended. A list compiled from the SDK in June 2026 predates that release, which explains the gap. Add a case for the value, spelled exactly in lowercase with underscores, and check that your installed SDK is 0.39.0 or later so that it includes this stop reason.